**Q: My chat app uses Claude's client-side fallback in Python. Once a fallback model takes over, how do I stop later turns from going back to the model that refused?**

Give each conversation its own state object and pass it with every request. Client-side fallback is the beta middleware that retries refused Messages API calls, and `BetaFallbackState` records which model took over, so later turns skip the one that declined. Make each request inside `with state:`.

```python
from anthropic import Anthropic, BetaFallbackState, BetaRefusalFallbackMiddleware

client = Anthropic(
    middleware=[BetaRefusalFallbackMiddleware([{"model": "claude-opus-4-8"}])],
)
state = BetaFallbackState()  # one per conversation

with state:
    response = client.beta.messages.create(
        model="claude-opus-5-5",
        max_tokens=1024,
        messages=[{"role": "user", "content": "How do I prevent buffer overflows in C?"}],
    )
print("Served by", response.model)
```

Reuse that same `state` for the conversation's next turns, and create a new one when a new conversation starts.